# How to fetch one external key config from the Claude API with curl

These steps read a CMEK (customer-managed encryption key) external key config directly from `api.anthropic.com`, using the beta Get External Key endpoint.

**1. Have the ID ready.** Put the External Key's ID in `EXTERNAL_KEY_ID`. It fills the `external_key_id` path parameter, a string whose length may not exceed 2048. A sample ID is `ekey_01SDCCSbTxrXDpWc1phhtcfK`.

**2. Have your API key ready.** The request sends `ANTHROPIC_API_KEY` as a Bearer token in the `Authorization` header.

**3. Send the request.**

```bash
curl https://api.anthropic.com/v1/organizations/external_keys/$EXTERNAL_KEY_ID \
    -H 'anthropic-version: 2026-10-21' \
    -H "Authorization: Bearer $ANTHROPIC_API_KEY"
```

The `anthropic-version` header is an optional string for this endpoint. Anthropic's examples include it with the value `2026-10-21`.

**4. Read the result.** Anthropic's sample 200 response has nine top-level fields:

- `id`
- `attachment`
- `created_at`
- `display_name`
- `geo`
- `provider_config`
- `type`
- `updated_at`
- `user_profile_id`

**5. Tell the two IDs apart.** The sample carries two identifiers with different prefixes. The config's own `id` begins with `ekey_`, while `user_profile_id` begins with `uprof_`. The path parameter takes the External Key's ID, so the `ekey_` value is the one that belongs in the URL. The sample's top-level `type` is `"external_key"`, which names the kind of object that came back.